**Choosing a Haiku model for Claude Code**

Anyone wanting a Haiku model in Claude Code can pick between two supported versions. Haiku 4.5 has a model ID that ends in a date, `claude-haiku-4-5-20251001`, while Haiku 5.5 has the undated ID `claude-haiku-5-5`. To set Haiku 5.5 as the default for future terminal sessions under zsh, put its ID in the `ANTHROPIC_MODEL` environment variable:

```bash
echo 'export ANTHROPIC_MODEL="claude-haiku-5-5"' >> ~/.zshrc
```